**An allow rule based on the sender's name string**

Omar, who maintains the firewall for a property management company, inspects a few incoming agent notifications and drafts a rule that admits only requests whose client-identifying header matches what he saw.

That rule has nothing dependable behind it. SEP-3415 (created 2026-10-05, status Final), which defines the Events extension for the Model Context Protocol (MCP), does not specify a User-Agent for webhook deliveries. It noted that a standard MCP user-agent format was under discussion in SEP-1336 and that deliveries would follow it if adopted. Even then, web application firewall (WAF) rules SHOULD NOT rely on user-agent matching as a security control.

Omar can pre-filter on guaranteed properties instead: `POST`, `application/json`, and the headers `webhook-id`, `webhook-timestamp`, `webhook-signature` and `X-MCP-Subscription-Id`. The receiver's HMAC verification remains the security boundary.